**Why older self-hosted runners counted time-limited sessions as interrupted**

On Claude Code self-hosted runners older than v2.1.260, a session that hit its time limit was always terminated by the runner, and the termination was always recorded in `sessions_interrupted_total`. The limit in question was the one set by the runner flag `--kill-session-after-min`. Check the runner version when reading this Prometheus counter, because later versions record a clean release at that limit in `sessions_completed_total`. The runner is the process that executes Claude Code cloud sessions on your hosts, and self-hosted environments are in public beta for Team and Enterprise plans.